The manager of a bicycle repair shop has outgrown the way her repair log is laid out in Zite. She needs a separate place for warranty claims, a new column for frame size, and an unused column removed. She asks whether that restructuring is possible through Claude.

The Zite plugin in the Claude marketplace lists tools for both levels of structure. Its four table tools are `get_table_schema`, `create_table`, `update_table` and `delete_table`. Its three field tools are `create_field`, `update_field` and `delete_field`.

Matching the tool names to her plan, `get_table_schema` fits checking the schema, or structure, of the current repair table. `create_table` fits the new warranty table, `create_field` fits the frame size column, and `delete_field` fits the column she no longer uses. Changes to an existing table or field correspond to `update_table` and `update_field`.